"Extending Claude's capabilities with skills and MCP servers" is an Anthropic article dated December 19, 2025. It explains the relationship between skills and the Model Context Protocol (MCP), where MCP connects Claude to third-party tools and skills teach Claude how to use them well. Anthropic wrote it in response to two of the biggest questions customers had raised since Skills launched: "How do skills and MCP work together? When should I use one versus the other?"